**I've got an Anthropic API key, so I assume I can script RBAC group membership no matter what kind of organization we are. Right?**

Not quite. The RBAC Groups API is available to Claude Enterprise organizations only, so the kind of organization you belong to decides whether you can use it. That restriction covers the Add RBAC Group Member endpoint, `POST /v1/organizations/rbac_groups/{rbac_group_id}/members`, which is the Claude API call that adds a User to an RBAC Group. If your organization is a Claude Enterprise organization, you can build the script around that endpoint, except for groups provisioned by an identity provider (source type `"scim"`), whose membership the API cannot modify. For any other organization, the RBAC Groups API isn't offered.